# Worked example: one Claude Code plugin, three ways to list it

A maintainer has a Claude Code plugin called `formatter` and drafts its entry for the marketplace's `marketplace.json` under three distribution plans. Only the `source` object changes.

**Plan A: a package on the team's npm registry.**

```json
{ "name": "formatter", "source": { "source": "npm", "package": "@<SCOPE>/<NAME>", "version": "^2.0.0", "registry": "https://npm.example.com" } }
```

The name in `package` has no version appended, so the range in `version` takes effect. The `registry` value points Claude Code at a registry other than the default.

**Plan B: a zip on an artifact server.**

```json
{ "name": "formatter", "source": { "source": "archive", "url": "https://artifacts.example.com/formatter-2.0.0.zip", "sha256": "6bfa50e3d2e00c052b46abe51fff89346ac803e45771f76dcf6df1ab74cca5e1" } }
```

The maintainer computes the zip's digest and pastes its 64 hex characters into `sha256`; uppercase and lowercase are both accepted. If someone later replaces the file at that URL with different contents, Claude Code refuses the download because it no longer matches.

**Plan C: output from a tool on each user's machine.**

```json
{ "name": "formatter", "source": { "source": "command", "command": "my-tool claude-plugin-path", "timeout": 120 } }
```

Suppose `my-tool` can need more than a minute. The default `timeout` is 60 seconds, so the entry raises it to 120, inside the permitted range of whole numbers from 1 to 600. The command string satisfies the format rules: printable ASCII only, no more than 500 characters, and no run of four or more spaces. No `mode` is given, so the default `copy` applies; the alternative value is `link`.